**Q: My Python SDK script lists Claude Enterprise members without me setting any headers. Now I want to reproduce it in cURL. What was the SDK adding?**

The SDK was sending two things for you: the key and the `anthropic-version` header. In Python, with `ANTHROPIC_API_KEY` set to your Admin API key, this is enough:

```python
client = anthropic.Anthropic()

users = client.organization.users.list(limit=20)
```

A cURL request has to supply both itself. Put the Enterprise Admin API key in the `x-api-key` header and include `anthropic-version` alongside it, filling in the API version you use:

```bash
curl "https://api.anthropic.com/v1/organizations/users" \
  -H "x-api-key: $ANTHROPIC_API_KEY" \
  -H "anthropic-version: <API version>"
```

Those two headers go on cURL requests to all the Claude Enterprise (claude.ai) user management endpoints. The key also needs a scope matching the request, here `read:members`.